**Q: Evals are expensive for us. Is running each candidate twice enough?**

Two runs can mislead you. Anthropic's tau2-bench retail searches, driven by the Claude API skill's `hillclimb` command, hit this twice on Claude Sonnet 5. In the first search, a prompt edit scored 79.8% on two runs and then 74.3% on three fresh ones. In the second search, a different prompt edit aimed at accuracy also scored 79.8% on two runs, fell to 73.7% on three fresh runs, and was reverted. Noise on these 57 held-out tasks was large: identical runs of one starting configuration differed by up to 5 tasks, spanning 42 to 47. A gain picked from two runs needs confirming on fresh runs before you rely on it.